**Q: Is it right that Delivery Hero's Herogen agent started as a tiny internal bet with just a few engineers?**

That's correct. Herogen, Delivery Hero's autonomous software delivery agent, began with three engineers. The Claude case study on Delivery Hero calls the origin scrappy and ties it to the company's approach to intrapreneurship, which means starting new ventures from inside an existing company. Rodrigue Schäfer, Vice President of Platform, said his group had a strong belief in the product and the technology. He described the staffing this way: "We pulled in a principal engineer and two staff engineers and put them on this as a virtual team, self-funded within my organization."